Two founders with no operations staff want a say in where their agent's code runs, but neither wants to maintain servers or work out how to keep one run separated from another. A friend at a larger company has the opposite situation: her team already has its own tooling for isolated execution.

Self-hosted sandboxes for Claude Managed Agents, in public beta as of Anthropic's May 19, 2026 announcement, fit both cases. A sandbox is the environment where the agent executes tools, and customers can bring any sandbox client they want. They can also start with one of four supported managed providers: Cloudflare, Daytona, Modal or Vercel. These providers handle the compute and isolation. The founders can pick a provider and follow Anthropic's cookbooks to set it up, while their friend brings the client of her choice.